**Q: What comes back after a successful connector approval through the Admin API?**

An HTTP 200 from the Approve Connector Request endpoint (`POST /v1/organizations/connector_requests/{directory_connector_id}/approve`) returns a Connector Request object, which gathers members' requests for one directory connector. Its fields are `type` (always `"connector_request"`), `status` (such as `"approved"`), `blocked`, `connector_id`, `created_at`, `latest_requested_at`, `directory_connector`, `resolution_id`, `resolved_at` and `resolved_by`.

The object has no ID of its own and is addressed by `directory_connector.id`. After approval, `connector_id` is the enabled Connector's ID (prefixed `mcpsrv_`). Note that `status` reports the requests, not whether the connector is enabled now.

The endpoint belongs to the beta Connectors API, requires the header `anthropic-beta: ce-connectors-2026-09-16`, and is available only to Claude Enterprise organizations without HIPAA readiness enabled.